An HTTP 400 on a Claude Managed Agents (beta) request with a `multiagent_20261001` block can mean that a feature was left with no agent to use. Check each side. For dynamic workflows, the phased background runs, the error appears if `workflows.predefined_agents` is empty and `workflows.inline_agents` is `{"type": "disabled"}`. For direct delegation, it appears if the roster `subagents.predefined_agents` is empty and `subagents.inline_agents` is `{"type": "disabled"}`. Listing one agent on the affected side satisfies the rule. Amazon Bedrock takes only the `coordinator` type.